**Q: Small Business plugin: what check comes before a skill reports a number?**

Anthropic's Small Business plugin sets one core rule in its "Absent is not zero" file. Before reporting any figure, a skill should ask two questions: what would make the figure look like this if the business were fine, and what would make it look like this if the data were broken? In the file's words, "If you cannot tell the two apart, say so instead of picking one." A revenue field returning `0.0` is one of its cases. It could mean the company earns nothing, but in the instance the file records, the data provider simply had no figure for it.